Release engineer Amara is running a delicate deployment script with Claude and wants that one conversation left alone, with no notes arriving from her other desktop conversations.

Claude Code has a setting for this. In the Code tab of Claude Desktop, Claude can send messages between sessions, and Claude Code checks each one against the receiving session's inbound controls. The check applies even when the receiver doesn't have cross-session messaging, the separate feature for messaging other Claude Code sessions, including terminal ones.

Amara sets `crossSessionInbound` to `refuse` in the deployment session. Claude Code then drops messages that other desktop sessions send to it and reports the refusal to the Claude desktop app.

Older versions behaved differently: before v2.1.234, Claude Code dropped every such message to a receiving session without cross-session messaging.